**`/v1/models` and model capabilities in the Anthropic Go SDK**

`/v1/models` gained lifecycle stage fields and a lifecycle stage filter in version 1.79.0 of the Anthropic Go SDK, released on 2026-10-07. That version also added `line` to model objects. In model capabilities, it added web search and code execution support, and it added `disabled` to the thinking types. Version 1.82.0, released on 2026-10-15, added `between_tools` to the thinking types in model capabilities.